One subsidiary of a robotics manufacturer answers "not found" every night, and another sometimes fails under heavy traffic. The developer's comparison script records both as empty results and concludes that their security sign-offs were removed.

In the Security posture daily check, built on the Claude Platform Compliance API, neither case is a change. The Security posture endpoint returns a 200, or a 404 on every run for an organization that it does not serve. A 404 means the organization is not read on this run. Pace the calls and retry on a 429; an organization whose calls still fail after the retries is also not read, and a failed call is not a change.

For organizations that return a 200, keep a list with the `evaluated_at` of each one's first 200. That time marks your first run for the organization, and later verdicts refer to it.